**Has anyone at Zoom said on the record whether users actually like the AI features more since Claude came in?**

Will Siegelin, Product Manager at Zoom, addressed this in Anthropic's case study on the company. He said: "The quality of our AI features has improved dramatically thanks to our ability to quickly integrate with the new models from Claude. We're seeing much higher user engagement and satisfaction, particularly with our automated meeting summaries and AI-assisted document creation." The claim is his, and he gave no percentage for engagement or satisfaction. The case study also lists increased user engagement and satisfaction among the outcomes for Zoom AI Companion, Zoom's AI assistant.